**Agent teams in Claude Code**

Agent teams are an experimental Claude Code feature, disabled by default, that coordinates multiple Claude Code instances working together. One session takes the role of team lead: it coordinates the work, assigns tasks, and synthesizes the results. The other instances are teammates. Each teammate works independently in its own context window and communicates directly with the other teammates. The user is not limited to the lead and can talk to any teammate directly.